**Counting identity providers by application, not by tenant**

Suppose a company keeps two SSO applications for Claude in the same Microsoft Entra ID tenant. Claude centralized management counts them separately, because its unit is the SSO application, plus that application's SCIM provisioning when directory sync is in use. That unit is called an identity provider. The users and groups one identity provider syncs through SCIM form its directory, and it can't have more than one. This matters in the multiple identity providers beta, open to parent organizations in centralized management on Enterprise plans and Claude Platform.